**Enterprise plan. No "Design system" in Claude's + menu or in Settings. Why?**

Check the organization setting before anything else. On Team and Enterprise plans, owners control the Design systems template, found under Organization settings > Artifacts, and on Enterprise it starts out switched off. If you aren't an owner, ask one to look at it. With access in place, you'll find Design system in the + menu of the message box and a Design systems page in Settings. The feature, which teaches Claude your brand for decks, designs and prototypes, is in beta on Pro, Max, Ultra, Team and Enterprise plans, and it isn't part of the Free plan.